What kind of resource is it, which upload does it refer to, and where should it be mounted? Attaching a file to a Claude Managed Agents (beta) session answers those three questions with one small object. The kind is `type: "file"`, the upload is identified by its returned `id` in `file_id`, and the location is `mount_path`. The object goes in `resources` on `client.beta.sessions.create` in TypeScript.

```typescript
import fs from "fs";

const file = await client.beta.files.upload({
  file: fs.createReadStream("data.csv"),
});

// Inside client.beta.sessions.create:
// resources: [{ type: "file", file_id: file.id, mount_path: "/data.csv" }]
```